**`allowedPluginMcpServers` and `deniedPluginMcpServers` in Claude Desktop on 3P**

`allowedPluginMcpServers` and `deniedPluginMcpServers` are two administrator settings in Claude Desktop on 3P (third-party). They decide which plugin servers sessions connect to. A plugin server is a remote MCP server that a plugin declares in its `.mcp.json` file and that the app shows as a connector. The lists also govern sign-in: when either list keeps a server out, users can't sign in to that server.